**`claude agents` on older Claude Code versions**

`claude agents` opens agent view, the Claude Code screen for dispatching and monitoring background sessions (full conversations that keep running without a terminal attached). Agent view is in research preview and has changed quickly from release to release, so an older Claude Code version may behave differently from what the current documentation describes. One difference is easy to spot: when you pass `claude agents` a flag that your installed version doesn't support yet, it rejects the flag with an `unknown option` error.